Deon runs operations at a design agency whose work is tracked in Asana. He would like an AI helper that sees the task list, hands out assignments, reads status reports and flags projects at risk, and he asks a developer whether one agent could do all of it.

Anthropic's May 22, 2025 announcement of four beta Anthropic API capabilities used almost this scenario as an illustrative example. A project management agent can use the MCP connector, which links Claude to remote Model Context Protocol servers, with Asana to reference tasks and assign work. It can upload relevant reports via the Files API and analyze progress and risks with the code execution tool. Throughout, it maintains full context while extended prompt caching keeps costs down. Anthropic offered this as an example of how the four capabilities combine in a single agent.